A Python-only project often has no `node` and no `bun`, so the claude-api skill's report builders cannot generate `report.html` for its Claude app eval. Hand-written HTML remains off limits in that situation. The results are reported from the rows in `results.jsonl`: each case, its split, and the primary metric averaged per variant across status-ok repetitions, the same numbers a builder would have written to `trajectory/scores.tsv`. The resulting deliverable is a markdown table, accompanied by the paths to the trace files.